A construction estimating tool has 300 contractors paying for Claude through their own organizations. Forty run a sandboxed agent on their own tokens; the rest are charged with the back end's credential. The team just swapped the back-end account and dreads contacting all 300.

Only the forty need contacting. With Linked billing (beta, Claude API), recovery from changing the operator service account, the account that bills linked customers, goes like this:

1. Make the back end authenticate as the new operator service account. That account must be a member of the app's default workspace, where requests with customers' own access tokens run.
2. Link again each customer whose tokens the product uses, following the "Link a customer again" procedure.

Customers billed solely as the operator service account need nothing further. This applies to a changed account; an archived one requires every customer to link again.